`status.healthy` is a field on an External Storage, the Admin API's record of a customer-owned bucket for Enterprise Frontier Safeguards (EFS, in beta on Claude Platform). For the statuses `available` and `active`, it says whether the bucket passed its latest check. The Claude Console shows `false` as **Failed last check**. The field can stay `true` after the bucket stops working, so watch for new objects under `slab/`.